Claude Sonnet 5.5 and Claude Sonnet 5.6 are the two Sonnet versions in the compaction and preserved thinking beta, and a single platform tells them apart. Sonnet 5.5 is listed everywhere the Messages API offers the feature: the Claude API, Claude Models on Google Cloud (Google managed), both Microsoft Foundry hosting options, Claude Platform on AWS and Amazon Bedrock. Sonnet 5.6 has the same reach except for Amazon Bedrock. The feature keeps thinking blocks usable in turns retained after the API writes a summary of older messages.